**The minimum needed to create a skill**

Building a skill for an AI agent under the open Agent Skills format takes a folder and a single required file inside it. Bundled code, documentation and templates can all be left out. The file that cannot be omitted is the one holding the skill's metadata and instructions, and it is named `SKILL.md`. A folder called `my-skill` therefore needs `my-skill/SKILL.md` to be an Agent Skill.